**Colleagues want the agent in Teams**

A prototype agent answers research questions in a web page, and now coworkers ask to reach it from Teams. With Vercel's Chat SDK, the handler stays as it is and the adapter gets swapped; Slack, Discord, and WhatsApp are reached the same way. Anthropic's example of this design on Claude Managed Agents (beta) starts as a browser chat and gives each conversation a single persistent session. It is the research analyst, found at `managed-agents/chat-sdk` in the `anthropics/claude-quickstarts` repository.